**`BetaRunnableTool` in the Claude C# SDK**

`BetaRunnableTool` represents one tool for the C# SDK's tool runner, a beta helper that runs tools when Claude calls them. It carries a `Name`, a `Definition` and a `Run` delegate. The definition is a `BetaTool` with its own `Name`, `Description` and `InputSchema`, while `Run` holds the code that executes on a call. Below, the same name appears at both levels.

```csharp
using System.Text.Json;
using Anthropic.Helpers.Beta;
using Anthropic.Models.Beta.Messages;
using InputSchema = Anthropic.Models.Beta.Messages.InputSchema;

var getWeatherTool = new BetaRunnableTool
{
    Name = "get_weather",
    Definition = new BetaTool
    {
        Name = "get_weather",
        Description = "Get the current weather in a given location.",
        InputSchema = new InputSchema
        {
            Properties = new Dictionary<string, JsonElement>
            {
                ["location"] = JsonSerializer.SerializeToElement(new { type = "string" }),
            },
            Required = ["location"],
        },
    },
    Run = (toolUse, _) =>
    {
        var location = toolUse.Input["location"].GetString();
        return Task.FromResult<BetaToolResultBlockParamContent>(
            $"Weather in {location}: 20°C, sunny"
        );
    },
};
```